A physics-homework checker started life on Claude Haiku 4.5 with a hard token allowance for the model's reasoning. When its author tries newer models on the Claude API, each one answers with a 400.

The allowance is the fixed thinking budget, `thinking: {type: "enabled", budget_tokens: N}`. It has been removed on Claude Opus 5.6, Claude Sonnet 5.6, Claude Opus 5.5, Claude Opus 5, Fable 5/5.1/5.2 and Opus 4.8/4.7. On those models the request body carries adaptive thinking in its place:

```json
{"thinking": {"type": "adaptive"}}
```

Staying in the Haiku family does not avoid the error, because Claude Haiku 5.5 rejects `budget_tokens` with a 400 as well. Claude Haiku 4.5 accepts it on every API version, which explains why the original checker never complained.